Ussama Baggili, a partner at PwC, told Anthropic that the firm is trying to get people thinking differently "by treating Claude as a capable colleague." PwC started with coding, which he called the obvious entry point. He then discovered that much of what Claude Code is good at is analysis, meaning working through a problem before the coding begins. He realized that the analysis itself was the deliverable once it had been polished, and this changed how he thought about who should be using Claude Code.